Holding a key that calls Claude successfully doesn't mean it can administer workspaces on Claude Platform. Scope is what matters: keys limited to one workspace, workspace keys among them, fail on the Admin API's workspace endpoints. A personal or service account key needs organization scope, and even then it can do only what its user or service account is permitted to do. The other two options for these endpoints are a Console Admin API key and an `org:admin` access token.